**Test plan: a client library for message threads**

*System under test:* a wrapper around the Claude API's Messages API that uses message threads (beta header `message-threads-2026-08-12`). It sends `"thread": {"type": "create"}` with the full conversation once, then `"thread": {"type": "continue", "previous_message_id": "<previous id>"}` with new messages only. "Replay" below means a new create request with the full conversation. Error responses are stubbed.

**T1. Thread gone.** Stub a 404 with `error.type` `not_found_error` and code `thread_not_found`. Expect a replay. This is the only thread error code with status 404; the other four are 400 errors typed `invalid_request_error`.

**T2. Retry overlaps the first attempt.** Stub a 400 `thread_continue_in_flight`. Expect the wrapper to let the running request finish and continue from its response `id`, or to replay.

**T3. Stale `id`.** Stub a 400 `thread_already_continued`, since a response `id` accepts one continue only. When the wrapper has the thread's newest response, expect a continue from that `id`. When that response was never received, expect a replay.

**T4. Fixed field drift.** The API keeps a fingerprint of the fixed fields beside the conversation, `system` and `tools`, and checks later requests against it. Stub a 400 `thread_fingerprint_mismatch`. Expect the wrapper to surface the message, which names the fields, and to start a new thread if the change was intended.

**T5. Async tool still running.** Send a continue request with a `tool_result` block whose `status` is `"running"`, then one with a later block for that call. Either can draw a 404, because threads support async tools only in some cases. Expect the wrapper to handle it.

**T6. File cleanup.** Threads point to files by reference. Assert that the wrapper's cleanup routine removes no file of a conversation while its thread is in use.